**Q: Whose identity do Anthropic's own agents run under?**

According to Deputy CISO Jason Clinton, everything Anthropic deploys sits at one of two ends of what he calls the agentic identity spectrum. One end is the system service account, which has no human identity attached. The other end is the human credential, where the person at the keyboard is accountable. His CISO's guide to agentic AI flags the middle of the spectrum as the trouble spot. There, an agent carries a person's delegated identity into systems that person is not watching, and accountability gets ambiguous. Clinton writes that "ambiguous accountability is how incidents become unexplainable."